**`FileChanged` versus `PostToolUse` with `Edit|Write` in Claude Code**

`FileChanged` is the Claude Code hook event for running a hook when a specific file changes on disk, whatever wrote it. It covers a gap in `PostToolUse`, the event that fires after a tool completes successfully and matches on tool name. A `PostToolUse` hook matching `Edit|Write` doesn't run when a `Bash` command or a process outside Claude Code rewrites the same file.